Someone who wants Claude to put a website, web app or API online and run the hosting can find a plugin for that job in the Claude marketplace. It handles deployment, gives the project a live URL, and can add a database, file storage or a server. The plugin is called Ample Computer, and its page is claude.com/marketplace/plugins/ample-computer.